A chief operating officer assumes that the AI tools her developers use will stay within engineering, and she wonders whether to expect demand from other departments. Anthropic's case study of Satispay, the Italian payment network, records what happened there. Claude Cowork spread organically across several business units. Once Claude skills became visible internally, requests came in at roughly 20 a day from finance, legal, marketing and operations. The CFO was among those asking, and wanted access to financial analysis skills he had spotted himself. The expansion surprised even Chief Technology Officer Fabio Rapposelli. "People across the company knew they had AI-shaped problems," he said. "When the tool showed up, they didn't need permission to solve them."